Parents who withdraw a child from a summer camp get part of the fee back. The camp's first refund tool for its Claude API agent took three inputs: the refund, a dollar figure, and a recipient. It checked for the director's approval, but a doctored email could still change the figure or the recipient, and a repeated call could pay twice.

A safer `issue_refund` tool takes only the refund's ID, with the Python signature `issue_refund(refund_id: str) -> dict[str, str]`. Once the ID is found among approved refunds, the payment code follows two rules. It takes the amount and the payee from the camp's own record of that refund instead of from Claude's call, and it pays each refund only once. With the ID as the sole input, Claude's call has no field in which to supply a different amount or payee.